"Do I have to pay for a subscription before I can talk to the assistant on my watch?" a nursing student asks her flatmate. She uses Claude on the Free plan, and he has Pro.

She does not need to change plans. Anthropic lists Claude for Apple Watch, which lets users talk with Claude from the wrist, as available on all plans: Free, Pro, Max, Ultra, Team, and Enterprise. Both flatmates are covered. There is an exception that concerns organizations: Claude for Apple Watch isn't available to some of them, including those that have enabled HIPAA. On Enterprise, it was also off by default at launch, and an owner can turn it on. The student starts by updating Claude on her iPhone, then opens Claude on the watch with the iPhone nearby.